**The Revoke action for MCP tunnel connect tokens**

**Revoke** is an item in the three-dot menu of a connect token on an MCP tunnel's page in claude.ai, for Claude Enterprise organizations. An Owner, meaning a person with the Owner or Primary Owner role, uses it to retire an old connect token, the credential that the tunnel client reads at startup. The Owner reaches the tunnel's page from **Organization settings > Tunnels** and identifies the right token by its partial **Token** value.